Before approving a security check on employee-made skills, a finance manager named Hiro asks his IT lead two things: who pays for it, and whether it eats into staff allowances.

For skill scanning in Claude Desktop on third-party (3P), the answers follow from how a scan runs. The app sends the text of the files in the skill or plugin to a Claude model on the organization's own inference provider. It uses the same credential that the user's sessions use.

The organization therefore pays its inference provider for scans, and a scan's tokens count toward the user's token limit. A scan starts each time a user creates, uploads, or edits a skill or plugin in the app, or has Claude save one, so Hiro should expect more usage from frequent editors. A user who is over their token limit can get a **Not reviewed** result and can't use that saved version.